**`expose_download_paths` and `download_failed`: what download reports reveal**

`expose_download_paths` (TypeScript: `exposeDownloadPaths`) is a file policy option in the browser toolset, a beta part of the Anthropic Python and TypeScript SDKs. Setting it to true is one of two requirements for a download's `path` to show up in the state report; the file must also be inside the download directory. Failed downloads offer another route for leaks. When your driver, the code operating the browser, reports a `download_failed` state change, give `error` a fixed phrase, since exception text may hold the path or the URL.